Six months after launching a Claude assistant for her developer community, Ingrid finds that the GitHub part never ends. Users wanted repositories first, then pull requests, then issues, and now projects. Each request adds code, and her test suite and upkeep grow along with it.

Ingrid has run into the problem that the Model Context Protocol (MCP) solves. GitHub has massive functionality, covering repositories, pull requests, issues, projects, and much more. A complete integration built by hand means authoring a very large number of tool schemas (the definitions of each tool) and functions (the code that runs), and the developer must write, test, and maintain all of it.

MCP moves tool definitions and execution to dedicated MCP Servers. Ingrid's server acts as an MCP Client and connects to a GitHub MCP Server that already has those tools implemented.